`python-lsp` is the skill bundled with the MSApps Python LSP plugin from the Claude marketplace. Its description instructs Claude to use it "whenever Claude needs semantic intelligence on Python source" and lists five cases: type errors, import resolution, go-to-definition, find-references, and hover type information. The description also gives trigger phrases that should prompt its use, and "Python LSP" is one of them.